A developer who knows the name of one Claude model may be tempted to change a version number in its ID string and send the result to the Claude API. That habit is unsafe, because incorrect identifiers produce API errors. The rule for Claude API requests is never to guess or construct the value: copy an exact, valid model ID, and choose the model's alias whenever one is available.